**Agent SDK and Anthropic SDK are the same thing for tracing purposes, right? One guide for everything?**

They're handled separately. The OpenTelemetry tracing guide for the Claude API and the Anthropic SDK covers Messages API requests, tool uses, and Managed Agents sessions. Three other products each have a guide of their own:

- **Agent SDK:** [Agent SDK observability](https://code.claude.com/docs/en/agent-sdk/observability)
- **Claude Code:** [Claude Code monitoring](https://code.claude.com/docs/en/monitoring-usage)
- **Cowork:** [Cowork activity monitoring](https://support.claude.com/en/articles/14477985-monitor-claude-cowork-activity-with-opentelemetry), which uses OpenTelemetry

If your application is built on the Agent SDK, begin with Agent SDK observability. If it calls Claude through the Anthropic SDK or another API client, choose between SDK tracing, API tracing, or both.